**`--force-conflicts` when restarting sandboxes on Kubernetes**

`--force-conflicts` is added to a rerun of `helm upgrade` when the command stops on a conflict over `.spec.replicas` alone while starting sandboxes after a self-hosted Claude Managed Agents restore. The upgrade runs on each sandbox chart release, starts its dispatcher, and applies workspace retention `0`. Don't scale the dispatcher up beforehand, and don't use `helm rollback`, which can raise the value again. On Docker Compose, the command that applies `0` is the one below; `docker compose start` keeps the old value.

```
docker compose up --build -d
```